**Briefing: what the Zoom plugin's React Native Meeting SDK skill is built on**

The partner-built Zoom plugin in Anthropic's `knowledge-work-plugins` GitHub repository is a Claude plugin for planning, building and debugging Zoom integrations. One of its skills covers Zoom's Meeting SDK for React Native. That skill records its provenance in the file `partner-built/zoom-plugin/skills/meeting-sdk/react-native/references/official-sources.md`.

The package version behind the skill is 6.7.2. The skill lists the Zoom Meeting SDK React Native package 6.7.2 as a primary source and notes that it was examined by "local archive analysis". Two Zoom publications stand beside the package as primary sources:

- Zoom's docs for the React Native Meeting SDK are at https://developers.zoom.us/docs/meeting-sdk/react-native/.
- Zoom's reference for the React Native modules is at https://marketplacefront.zoom.us/sdk/meeting/reactnative/modules.html.

Crawled snapshots of both complete the primary list. The docs snapshots are given as `skills/raw-docs/developers.zoom.us/docs/meeting-sdk/react-native/`, and the reference snapshots as `skills/raw-docs/marketplacefront.zoom.us/sdk/meeting-sdk/reactnative/`.

Two further links are labelled as related rather than primary. One is Zoom's Meeting SDK auth page at https://developers.zoom.us/docs/meeting-sdk/auth/, and the other is Zoom's quickstart repository at https://github.com/zoom/MeetingSDK-ReactNative-Quickstart.

The skill therefore rests on five primary items: the docs, the modules reference, the 6.7.2 package archive, and the two sets of crawled snapshots.